# Memo to the network team: a choice about the auth server allowlist

We are connecting an OAuth-protected MCP server to Claude Platform with MCP tunnels (research preview), and we need a decision from you.

**What is blocked.** Our authorization server filters by source IP. Anthropic's back end has to call `/token`, `/register` and the discovery endpoints, the allowlist stops those calls, and OAuth fails.

**Option A: widen the allowlist.** You add Anthropic's egress ranges.

**Option B: use the tunnel.** We route those server-to-server calls through the MCP tunnel, and Anthropic's egress ranges stay off the list. The one endpoint that browsers use, `/authorize`, remains on the public hostname that the allowlist includes today. Token requests, client registration and discovery arrive through the tunnel.

**Work on our side for option B:**

1. Give the tunnel proxy a route to the authorization server, then restart the proxy:

   ```yaml
   routes:
     mcp: http://your-mcp-server:8080
     auth: http://your-auth-server:8080
   ```

2. Have the authorization server publish split-endpoint discovery metadata at `/.well-known/oauth-authorization-server`, with `authorization_endpoint` on the allowlisted host and everything else on the tunnel.

3. Update the MCP server's `/.well-known/oauth-protected-resource` response so that it refers to the tunnel issuer. `<tunnel-domain>` stands for the domain assigned to our tunnel:

   ```json
   {
     "resource": "https://mcp.<tunnel-domain>",
     "authorization_servers": ["https://auth.<tunnel-domain>"]
   }
   ```

Option A is a change in your system, and option B is three changes in ours. Tell us whether you are willing to allowlist the egress ranges; if you would rather not, we will start on option B.